Output structure is one of the system prompt additions suggested in the Chief of Staff breakout of Anthropic's agent-sdk-workshop, where an agent prepares briefings for a startup CEO. The example instruction, added to the system prompt in `config.py`, reads: "Briefings must have three sections: Context (what's happening), Ask (what decision is needed), Recommendation (your take)." The "your take" in that line addresses the agent, so the Recommendation part carries the agent's own view.